**Planning a CMEK rollout on Claude Platform on AWS next week. What access should the person doing it already have?**

That person needs access on both the Claude side and the AWS side. In the Claude Console, they must hold the **Admin** role. In AWS, they must be able to create AWS KMS keys and set key policies, which means `kms:CreateKey` and `kms:PutKeyPolicy`. Those two permissions have to apply in the AWS account that hosts your organization.

One prerequisite belongs to the organization, not the individual: customer-managed encryption keys (CMEK) must be turned on for it. Confirm that first. These aren't the only prerequisites, since the IAM principal used to sign in also needs its own `aws-external-anthropic` permissions for steps such as adding and attaching the key.